Web search and web fetch in Claude Managed Agents (beta) execute on Anthropic's servers, and this stays true when the rest of the agent's tools run in a self-hosted sandbox. Your firewall therefore has no effect on them. The control that does apply is each tool's domain list, `allowed_domains` (`allowedDomains` in Java and PHP, `AllowedDomains` in C# and Go), which you set on each of the two tools.